Every Monday, a nonprofit's developer runs a donation analysis script that defines the model, prompt, tools and installed packages from scratch. He wonders which parts really need rebuilding.

In Claude Managed Agents, Anthropic's hosted agent runtime, only the session is new each time. The agent (model, system prompt, tools, MCP servers and skills) and the environment (a container template with packages and network access) are created once and reused across runs. A session, the running agent instance inside an environment, is created for each conversation. With the Python SDK, the Monday job refers to the existing objects and mounts that week's uploaded file:

```python
session = client.beta.sessions.create(
    environment_id=env.id,
    agent={"type": "agent", "id": agent.id, "version": agent.version},
    resources=[{"type": "file", "file_id": dataset.id, "mount_path": MOUNT_PATH}],
    title="Sales analysis",
)
```

Here `dataset` is the uploaded CSV and `MOUNT_PATH` is an absolute path inside the container.